The vendor-agreement-review skill in the commercial-legal plugin (anthropics/claude-for-legal) begins by checking `## Matter workspaces` in the practice-level CLAUDE.md. If `Enabled` is `✗`, the default for in-house users, the skill uses practice-level context and the matter machinery stays invisible. If workspaces are enabled but no matter is active, Claude is to ask: "Which matter is this for? Run `/commercial-legal:matter-workspace switch <slug>` or say `practice-level`."